`timeout`, given in milliseconds on the client or on one request, switches off the long-request check in the Anthropic TypeScript SDK whatever its value. That check refuses non-streaming Messages requests with `max_tokens` above 21,333. Use this route only when you can neither stream nor lower `max_tokens`: some networks might drop idle connections, and a long non-streaming request can then fail or time out with no response from Anthropic.

```typescript
await client.messages.create(
  {
    max_tokens: 30000,
    messages: [{ role: "user", content: "Hello, Claude" }],
    model: "claude-opus-5-6"
  },
  { timeout: 20 * 60 * 1000 } // turns off the check for this request
);
```